Memory and disk use in Claude Code improved on October 14, 2026, for sessions that involve PDF files. The gain came from what the session transcript holds: a PDF's bytes are no longer stored there. This applied to PDFs brought into the conversation with an `@` mention and shipped in version 2.1.299.